The `CountTokens` API belongs to Amazon Bedrock and serves as the access route to Claude token counting on Amazon Bedrock (bedrock-runtime). Token counting estimates a Messages API request's input tokens before the request is sent. Through `CountTokens` on that platform, its status is Available for exactly four models: Claude Opus 4.6, Claude Opus 4.5, Claude Sonnet 4.6 and Claude Haiku 4.5. Any Claude model outside those four lacks token counting on bedrock-runtime.